Four tickets reached a university help desk in one morning. One lecturer signed in through Ping and read "Account creation is blocked." Another ended up in a free personal Claude account. A third saw "Check which account you're signed in to." A research programmer got an email error in the terminal.

All four can be symptoms of one fault, the Ping Identity SSO/SCIM email mismatch, which affects Claude Enterprise plans and Console organizations using SCIM provisioning. The first message means SSO succeeded but Claude found no matching provisioned account. Landing on a free account happens when organization creation is not restricted, so the person bypasses the organization. The third means the SSO callback showed a different email than the one entered. The fourth is the Claude Code CLI reporting an email mismatch during authentication. The desk should compare the email sources used by SCIM and SSO.